A release engineer's Claude Code mod asks for confirmation before risky commands. She wonders what happens in the nightly job, where nobody is at the keyboard, or when a colleague types "maybe later" instead of choosing an option.

The behavior of `$.ui.ask`, the method that puts a question to the user, covers both. It resolves to the typed text when the user types an answer, and it rejects in a `claude -p` run or when the user dismisses the question. Inside her `tool.call` hook she defaults to refusing:

```javascript
let answer = 'Refuse'
try {
  answer = await $.ui.ask('Run this command? ' + e.command, ['Run it', 'Refuse'])
} catch {}
if (answer !== 'Run it') return { deny: 'The user declined this command. Ask before trying a different approach.' }
return next(e)
```

A rejection leaves `answer` at `'Refuse'`. Typed text refuses the command too, unless it equals `Run it` exactly.